**Spotting members who left on their own**

*We had an admin disappear from our organization. How do I check in the Claude Compliance API whether they left voluntarily, and whether they really were an admin at the time?*

Query `GET /v1/compliance/activities` for the type `org_user_left`. This activity records that a user removed themselves from the organization. Its `previous_role` field gives the role the member held before leaving, with values such as "user" or "admin". The field is optional and can be null, so it may not be there on every row. If you find no `org_user_left` activity, check `org_user_deleted`, the type that records a user being removed from the organization.